For weeks, a freelance developer has estimated the size of her agent's instructions by pasting them into a word counter and guessing at a conversion. Her client now wants to know how many tokens the standing instructions and tool definitions take up before any conversation begins.

On the Claude API, `count_tokens` answers that with a measurement. The Claude Cookbook guide "Cost Optimization on the Claude API", a notebook built on Anthropic's Python SDK, does exactly this for its example agent, a claims adjuster for the fictional Acme Insurance. After defining the system prompt and tool schema, which together are called the agent's prefix, the notebook uses `count_tokens` to show what that fixed prefix weighs before a single user turn is added.

She can follow the same order: finish defining the system prompt and tools, then count them with no conversation included.